**Q: The Catalyst by Zoho plugin for Claude Code only covers the SDKs and CLI, right?**

No, its marketplace listing claims a wider scope. Catalyst by Zoho is a full-stack serverless cloud platform, and its official Claude Code plugin comes with Skills. According to the listing, those Skills cover all Catalyst services, the SDKs and the CLI (command-line interface), and they also extend to architecture patterns, pricing and migration guides. The last item the listing names is "Zoho MCP tool-based resource management," meaning the management of resources through Zoho MCP tools. SDKs and the CLI are therefore two of seven areas that the listing says the plugin's Skills address.